A developer advocate at a bank follows community discussion about the Model Context Protocol (MCP) for her colleagues. She notices that a group for her industry and a group for large organizations in general list similar topics, and she wonders whether the two ever talk to each other or whether the overlap is a mistake.

The overlap is acknowledged. The MCP Enterprise Interest Group (Enterprise IG) names the Financial Services IG (FS-IG) as a related group, because several enterprise concerns are shared between them: compliance, audit and regulated environments. Cross-posting and joint sessions between the two groups are to be coordinated where appropriate.

That wording is conditional, so she should not assume that every thread appears in both places or that every meeting is shared.